Some businesses have no such system at all: a referral surface has no cart, and a venue has no restocks. In `anthropics/commerce-agents` the agent then drops that system's tools and prompt lines on every path, and the backend method raises `NotImplementedError` as a guard against accidental calls. The removal is done by switching off a config flag. `ShoppingAgentConfig` has `enable_cart`, `enable_orders`, `enable_policies` and `enable_fulfillment`; `MerchantAgentConfig` has `enable_listing_edits`, `enable_inventory`, `enable_pricing` and `enable_campaigns`.